**Briefing: Data Paths and Safeguards in mcp-server-fhir**

Subject: the experimental FHIR connector shipped in Anthropic's `healthcare` plugin, which is not validated for clinical use.

**Where data travels.** The server is a subprocess on the user's machine, and its FHIR API traffic runs directly to the electronic health record (EHR) system. Tool results that reach the calling agent then enter that agent's conversation with its LLM provider. According to the README, that leg should be handled under the agreement appropriate to the deployment; the README also states that it is not compliance advice.

**Stored credentials.** The base URL and access token are cached to `os.tmpdir()` for at most 1 hour, with mode 0600 and an ownership check, so that a respawned stdio subprocess keeps its connection. The refresh token stays in memory, with no OS keyring, so each session or host whose access token has expired needs a new SMART login.

**Document fetching.** `get_document_content` follows `attachment.url` to `Binary/{id}` only on the same origin. It decodes plain text, markdown, HTML/XHTML, RTF/richtext and XML/C-CDA narrative sections in-process and marks the output as untrusted: `{id, content_type, text, untrusted: true}`. PDF, DOCX, images and any CDA wrapping a base64 body come back as `{text: null, reason: "binary_not_extracted"}`.

**Known gap.** The guard against server-side request forgery (SSRF) matches hostname patterns rather than filtering at the socket. It rejects literal private and link-local IPs and known metadata hostnames. It does not reject a hostname that resolves through DNS to a private IP, a time-of-check/time-of-use (TOCTOU) weakness. The README considers this mitigated by the user's-own-machine threat model and lists full socket-level filtering as a follow-up.